How much thinking should a workload pay for after leaving Claude Fable 5.1? On Claude Fable 5.2, the model thinks before almost every reply at `high` effort and above, so easy requests may take longer or cost more than needed. At `low` and `medium`, long multistep tasks more often end a turn before the work is finished. Evals settle the tradeoff: during migration, rerun them across a range of values of the effort parameter, the setting for thinking depth. Begin that sweep at the value Claude Fable 5.2 uses by default, which is `high`.